**I'm new to this and have been asked to build our first model eval. Where should the tasks come from, and how tough should grading be?**

Take the tasks from your real work, and grade against the standard your own people are expected to meet. That is the first recommendation in Anthropic's article "How to evaluate new models," which presents it as the way to understand how a model will perform on your work. Rogo, which operates an AI platform for financial firms, and the hedge fund Walleye Capital both design their evals this way. They create the tasks, the reference answers, and the rubrics (the grading criteria) together with domain experts who actually do the work.